An accounting firm's Slack bot posts cryptic identifiers in place of stage titles while an agent categorizes a year of receipts in bulk. The developer expected a title on the "stage began" message and found none.

In Claude Managed Agents (beta), the `workflow_run.phase_started` event of a dynamic workflow run (a multi-thread job for work with many pieces) carries `workflow_run_id` and `workflow_run_phase_id`, with no name. Names come earlier, in the `phases` list of `workflow_run.created`. The bot saves that list per run and looks the id up, as in this plain Python helper:

```python
def phase_label(phases, workflow_run_phase_id):
    names = {p["id"]: p["name"] for p in phases}
    return names.get(workflow_run_phase_id, workflow_run_phase_id)
```

Today the id is always a phase's `id` in `phases`. The API doesn't promise that a started phase is in the list, so the helper falls back to the id itself.